# Team conventions for agents built with Claude Managed Agents in PHP

These rules suit a codebase on PHP SDK 1.0.0 or later. An agent is the reusable, versioned definition; a session is one run of it.

**1. Define the agent once.** Pass the name, model (`claude-opus-5-6` in our examples), system prompt and tools to `$client->beta->agents->create()` during setup and store the ID. Session code then points at that agent and at an environment.

**2. Start from the standard toolset entry.** It sets `auto` permissions and disables both web tools:

```php
BetaManagedAgentsAgentToolset20260401Params::with(
    defaultConfig: BetaManagedAgentsAgentToolsetDefaultConfigParams::with(
        permissionPolicy: BetaManagedAgentsAutoPolicy::with(),
    ),
    configs: [
        BetaManagedAgentsWebFetchToolConfigParams::with(enabled: false),
        BetaManagedAgentsWebSearchToolConfigParams::with(enabled: false),
    ],
)
```

Ship it together with an event loop that answers paused calls, since `auto` can hold a call for approval. Runs without a watcher answer `deny`. A loop that answers `allow` to everything is not permitted.

**3. Justify web access from the job description.** Flip `enabled` to true on `web_fetch` or `web_search` only if the stated work requires the web. General-purpose and open-ended agents keep both off.

**4. Change prompts with an update.** Versions are immutable, so a changed prompt arrives as a new version. Record `$updatedAgent->version` afterwards.

```php
$updatedAgent = $client->beta->agents->update(
    $agent->id,
    version: $agent->version,
    system: 'You are a helpful coding agent. Always write tests.',
);
```

**5. Log the archive time.** The archive call returns the archived agent, which carries the timestamp:

```php
$archived = $client->beta->agents->archive($agent->id);
echo $archived->archivedAt->format(DateTimeInterface::ATOM);
```